**`output_behavior` on dream creation in the Anthropic C# SDK**

`output_behavior` is a setting on dream creation that selects how a dream treats memory stores. It offers two choices: create a new memory store, or update the input store in place. The Anthropic C# SDK added it in version 12.41.0 (2026-08-19), about a month after version 12.36.0 (2026-07-16) first added support for dreaming.